**Answering "where is the pointer?"**

While building an agent that arranges shapes in a floor-plan drawing program, a developer sees a call arrive with no arguments at all. Unsure what to send back, she has been replying with a full screen capture.

The call is `cursor_position`, a member tool of the computer use toolset (`computer_toolset_20260801`) on the Claude API. Its empty input is expected:

```json
{
  "type": "tool_use",
  "id": "toolu_01Ekh3vqB6yTs2mNc4Rw8pLd",
  "name": "cursor_position",
  "toolset_name": "computer",
  "input": {}
}
```

Claude is asking where the mouse pointer currently sits, and the right reply is text rather than an image. Her handler should return a short text result with the position, for example `X=512, Y=384`. The numbers are in screenshot pixels, meaning the pixel space of the full-display screenshots her application returns, with the origin at the top left.